**Questions and answers on the design of Anthropic's buying agent**

The answers below reflect what Carl Johnson, a sales development leader at Anthropic, wrote on September 30, 2026 about the Claude-powered agent that handles most of the company's inbound customers.

**What was the agent meant to achieve?**
Anthropic wanted each customer to receive a knowledgeable answer at any hour and in any language, and to purchase in whatever way they preferred. Often that means buying with no sales rep involved. A second aim concerned the reps, whose time was to go to the conversations where they can change the outcome.

**What is it made of?**
Johnson called the design simple: a prompt, a handful of tools and Claude, running on Claude Managed Agents (beta).

**Which work does the platform take on?**
Claude Managed Agents runs the agent loop and takes care of hosting, session management and tool orchestration. Anthropic's team therefore spent its effort on the prompt, the tools and the knowledge base, which Johnson identified as the three things specific to selling.

**Does the prompt spell out every qualification rule?**
The team moved the other way, and Johnson summed up the lesson as "Give Claude a goal, not rules." In its experience with this agent, a statement as simple as "Your goal is to understand customer requirements, qualify prospects, and recommend the best plan" was more effective than a flowchart listing every qualification requirement. Johnson did not name the Claude model version involved.

**Is the agent limited to customers who come looking for it?**
When Johnson wrote, customers discovered the agent on the website. He noted that Claude Managed Agents supports scheduled runs, which gives the sales team a path to explore other types of customer engagement.